**Q: Tried passing `mcp_resource_to_content(...)` into `client.files.upload()`. Is that how MCP resources get uploaded from Python?**

That helper builds a content block meant for a message. For uploads, the Anthropic Python SDK has `mcp_resource_to_file`, also in `anthropic.lib.tools.mcp`, which converts a Model Context Protocol (MCP) resource into a file object:

```python
from anthropic.lib.tools.mcp import mcp_resource_to_file

file_resource = await mcp_client.read_resource(
    uri="file:///path/to/data.json",
)
uploaded = await client.files.upload(
    file=mcp_resource_to_file(file_resource),
)
print(uploaded.id)
```

After the upload finishes, `uploaded.id` holds the file's ID. The snippet relies on `client`, an `AsyncAnthropic()` instance, and `mcp_client`, an initialized MCP session that you run. If the Claude API doesn't support the resource's value, the conversion throws `UnsupportedMCPValueError`.